**Q: Give me the scoreboard. How did Claude's advisor tool do in Anthropic's own tests?**

Gains were small or absent. Each pairing was compared with its executor (the model running the task) alone at the same effort:

- **Internal agentic-coding benchmark:** Claude Opus 5.5 at `high` with a Claude Fable 5.1 advisor scored 1.7 points higher, at the edge of run-to-run noise.
- **GPQA Diamond:** Claude Haiku 5.5 at `medium` or Claude Sonnet 5.5 at `high` with a Claude Opus 5.5 advisor stayed within noise.
- **Chartography:** Claude Opus 5.5 at `low` with a Claude Fable 5.1 advisor scored 7 points lower, beyond noise.

Only the coding executor consulted its advisor often; the others rarely or never did. The advisor tool is a beta feature.